Three client tools in one streamed Claude API request, for example `get_weather`, `search_database` and `send_email`, should by default all have unbuffered input turned on. Client tools are the user-defined tools that the developer describes in the request. Before applying the default, check one condition: the client must be able to cope with tool input that is invalid JSON. If it can, put `eager_input_streaming: true` on all three definitions. If it has no means of handling such input, omit the flag.